**Are Safety Case responses optional when the flag is obviously a false positive?**

Answer them anyway. A Safety Case in Enterprise Frontier Safeguards (EFS) on Amazon Bedrock is a file listing transcripts that automated review flagged as possible misuse. A false positive gets a response with `"determination": "no_violation"`, due within 7 calendar days of the Case's arrival.

Silence carries a cost. If an end customer's Safety Cases go unanswered and Anthropic can't reach you, the platform, that end customer might lose access to the models that EFS covers. Should that happen, contact your Anthropic account team to ask for access back.